# Worked example: diagnosing a failed Claude connector sign-in

A developer deploys an MCP server, adds it to Claude as a custom connector by URL, and sees "Authorization failed". The connector shows **Reconnect** in her list of connectors, which means that sign-in didn't finish.

**Step 1: gather evidence.** Connection failures between Claude and an MCP server are diagnosed with server-side logging plus the MCP Inspector, a tool that verifies protocol compliance and exercises an auth flow. She turns on request logging and points the Inspector's command-line mode at the server, using her own URL in place of this one:

```bash
npx @modelcontextprotocol/inspector --cli http://localhost:3000/mcp --transport http --method tools/list
```

**Step 2: decide how to spot Claude in the logs.** A colleague suggests filtering for this `clientInfo` value, which is one example of what Claude sends in the MCP `initialize` handshake:

```json
{ "clientInfo": { "name": "Anthropic", "version": "1.0.0" } }
```

She logs the field, since telemetry is a proper use for it, but she doesn't filter on the exact strings. The name and version vary, so a narrow filter could hide the handshakes she wants to see.

**Step 3: follow the checks for this error.** Troubleshooting for "Authorization failed", and for the error "Couldn't reach the MCP server", includes DNS resolution checks and OAuth discovery diagnostics. She runs both.

**Step 4: escalate with the right identifier.** If the checks don't reveal the cause, she files a support request and includes the failure's `ofid_` reference ID.